Before you can repeat changes or fix keys after restoring self-hosted Claude Managed Agents, your client needs a connection to the server, set up in a second terminal. Docker Compose users keep `docker compose` commands out of that terminal, since the server would otherwise receive the client's variables. Kubernetes users first expose port 8400 on `127.0.0.1` and leave that process running in the original terminal. With `$server` set to the server's Deployment name, the command is `kubectl port-forward`:

```bash
kubectl -n cma-server port-forward --address 127.0.0.1 svc/$server 8400:8400
```